# Skill or tool: where a folded subagent's prompt ends up

When Anthropic's single-agent-loop-kit folds a subagent into the main agent, the subagent's prompt is split mainly between two new homes. A skill is text the agent loads on demand; a tool is something the agent calls.

| | Skill | Tool |
| --- | --- | --- |
| Starting file | `templates/skill-template.md` | `templates/tool_spec.md`, one per tool |
| Takes from the prompt | Procedure and domain knowledge, in the skill body | Hard limits: policy checks, approval rules, "never do X unless Y" |
| Facts and reference material | A reference file inside the skill | A lookup tool, if the material is large or changes often |
| Role toward a hard limit | May explain it | Enforces it |

For the skill, `/skill-creator` can produce a draft and check it.

A hard limit can appear in both places for different purposes. The tool is where it is enforced, but the skill can still describe the rule so that the agent is able to tell the user why an outcome happened.

Two kinds of line go to neither column. Persona, tone and greetings are dropped because the voice belongs to the main system prompt. Instructions aimed at an older model, including shouting, "think step by step" and reminders to use tools, are dropped too. Together with the skill body, the tool and the reference file or lookup tool, these make the kit's five destinations for prompt lines.

The kit also describes how the skill body should read: like a briefing for a capable colleague. It states the goal, covers the steps that are not obvious, gives the reason behind each rule, and leaves out whatever the model would do anyway.